**I keep searching for a "paused" status on workflow runs and finding nothing. What's it actually called, and can I rely on being told?**

The state is named `idle`, and the event is `workflow_run.status_idle`. In Claude Managed Agents (beta), that event means a dynamic workflow run was paused. It carries the `workflow_run_id` and gives no reason for the pause.

Reaching the session budget, the spending cap set when the session is created, is one cause, but the event alone doesn't tell you whether the budget was responsible. You also can't count on it for every pause: one that follows an interrupt might not send `workflow_run.status_idle` at all. Show a neutral label such as "paused" when the event arrives, and avoid logic that blocks until it appears after an interrupt.